Tereza runs an online shop on Shoptet and has a list of worries. She isn't sure her discount codes make money, she wants someone to look over the storefront as a whole, and she would like to test changes that might turn more visitors into buyers. She wonders whether one tool covers all of this.

The Claude marketplace lists a plugin called Shoptet Sales & CRO Skills - Automations.app, which contains ten Shoptet skills. Her three concerns match three of its subjects: coupon profitability, storefront audits and conversion testing. The skills also cover product variants, checkout and shipping, opt-in capture, lifecycle email, Multishop and shopping feeds. Tereza can find the listing at https://claude.com/marketplace/plugins/shoptet-sales-cro-skills-automations-app.